To see who received parent-organization roles at the time a parent organization was enrolled in centralized management, look at the enrollment activity in the Claude Compliance API feed, `GET /v1/compliance/activities`. Every person listed is identified by `user_id`, the tagged ID of their account, and paired with a `role` of `"owner"`, `"admin"` or `"unspecified"`. These entries make up the `members` array of the `parent_organization_centralized_management_enrolled` activity; because the array is optional, it may be absent from a record.